**`image` and `document` blocks with uploaded files**

The `image` and `document` blocks are how a message uses an uploaded file on a self-hosted Claude Managed Agents server. When a message has a file in either kind of block, the server adds that file to the model requests of the session. The file comes from the Files API, which is in preview on self-hosted servers and needs a file store before it's on.